Batch scaling in a craft brewery's planning app keeps going slightly wrong. Brewers ask for ingredient amounts across a dozen tank sizes, and the developer wants those figures computed by a program instead of estimated in prose.

Claude Platform's code execution tool covers this. It lets Claude run Bash commands and work with files inside a sandboxed container. Turning it on takes one entry in the `tools` array of a Messages API request: a versioned `type` plus the name `code_execution`. With the Python SDK:

```python
import anthropic

client = anthropic.Anthropic()

response = client.messages.create(
    model="claude-opus-5-6",
    max_tokens=4096,
    messages=[
        {
            "role": "user",
            "content": "Compute the malt needed for 750, 1200 and 3400 liter batches at 0.218 kg per liter",
        }
    ],
    tools=[{"type": "code_execution_20250825", "name": "code_execution"}],
)

print(response.to_json())
```

The version shown, `code_execution_20250825`, supports Bash commands and file operations and behaves the same on every supported model. It needs no `anthropic-beta` header.